# Recipe: an allowlist for paused tool calls in Managed Agents (C#)

**Goal.** Let a Claude Managed Agents session (beta) use a few known tools without prompting anyone, and refuse every other call that pauses.

**The rule.** Approval logic belongs to your application. It can ask a person or evaluate a rule over the tool's name and input. A rule that approves everything is never acceptable, and denial is the answer when nobody is watching the run, so this function returns false for anything unlisted. The server and tool names are examples.

```csharp
HashSet<string> allowlist = ["wiki/search_pages", "wiki/read_page"];
bool Approve(string name, IReadOnlyDictionary<string, JsonElement> input) =>
    allowlist.Contains(name);
```

**The wiring.** Read the permission from the stream item `e`, then match on the type of `e.Value`. `Confirm` sends a `BetaManagedAgentsUserToolConfirmationEventParams` whose `ToolUseID` is the call's ID and whose `Result` is `"allow"` or `"deny"`.

```csharp
await foreach (var e in stream.Enumerate())
{
    string? permission = e.EvaluatedPermission?.Raw();
    switch (e.Value)
    {
        case BetaManagedAgentsAgentToolUseEvent call when permission == "ask":
            await Confirm(call.ID, Approve(call.Name, call.Input));
            break;
        case BetaManagedAgentsAgentMcpToolUseEvent call when permission == "ask":
            await Confirm(call.ID, Approve($"{call.McpServerName}/{call.Name}", call.Input));
            break;
    }
}
```

Prefixing `McpServerName` lets the rule identify which MCP server a tool belongs to.

**Custom tools need more branches.** Your process executes these, so `BetaManagedAgentsAgentCustomToolUseEvent` must handle each permission value. Only `"allow"` permits an immediate run. `"ask"` goes through `Approve` and `Confirm`, and an allowed call runs after the server has echoed the confirmation as processed. `"deny"` calls for no action, as the server replies to the call. An unrecognized or missing value should raise an exception such as `InvalidOperationException`, with the tool left unexecuted.